Priya runs data operations for a logistics firm. One of her team's tools takes a long time to finish a job, and she wants to know whether a single request from Claude can set that job running and collect the outcome later.

The Claude changelog describes a feature for this: MCP tools can start background tasks. An MCP tool call, meaning a request Claude makes to a tool on an MCP server through a connector, can now begin a long-running task in the background, and Claude picks up the result when the task is ready.

Two conditions apply. The connector has to support tasks, and the feature works in new chats in the unified Claude experience and in Claude Code on the web. Priya's first step is to confirm that her connector supports tasks, then open a new chat.